**Runbook: some Claude Haiku 5.5 conversations may be using stale reasoning**

*Why this runbook exists.* On the Claude API, thinking blocks sent back to a model with preserved thinking go through a prefix check, which fails when `system`, `tools` or an earlier message changed after the block was produced. If `thinking.block_binding.prefix_mismatch_behavior` is absent or `null`, the receiving model determines the outcome. Claude Haiku 5.5, like Claude Fable 5.1, Claude Opus 5.5 and Claude Sonnet 5.5, might return a 400 error or might return no error. In the second case the failing blocks reach the model, they are billed, and Claude works from reasoning about content that has changed. Error dashboards won't show it.

*Step 1: make it visible.* Add the beta header `thinking-binding-controls-2026-08-01` to production requests and keep `prefix_mismatch_behavior` unset. The header adds an `input_transformations` array to responses and leaves the model's input as it was. Log that array for every response.

*Step 2: read the logs.* Every block that failed and still reached Claude has one entry of its own:

```json
{
  "input_transformations": [
    {
      "type": "thinking_mismatch_allowed",
      "path": "messages.1.content.0",
      "reason": "prefix_binding_mismatch"
    }
  ]
}
```

Three such blocks in a request produce three entries.

*Step 3: fix the cause.* Find the code that rewrites earlier content and make it append-only: build `system` and `tools` once per conversation and put updates in new messages at the end.

*Step 4, optional: fail loudly.* Setting `prefix_mismatch_behavior` to `"error"` on every request, with the same beta header, turns each failure into a 400 error naming the first invalid block, which code can catch.